Greg's accountant keeps asking him for tidy month-end paperwork, and tax deadlines catch his photography business with unfinished books.

The Small Business plugin for Claude has a skill for each problem. For month end, `/close-month` closes the books, updates the cash forecast, and writes the close packet for the accountant. It runs `month-end-prep`, `cash-flow-snapshot` and `report-builder`. For tax time, `/tax-prep` first makes sure the books are closed and then prepares quarterly taxes or a 1099 list for the accountant. It runs `month-end-prep` and `tax-season-organizer`. Both ask for Greg's decision between steps. He types `/` in the chat bar to pick either skill, or he describes the job in plain English and lets Claude choose.